Four different request templates power a veterinary clinic's software: visit summaries, dosage explanations, appointment booking, and lab-result filing. After the model ID changes to `claude-fable-5-2`, all four fail with status 400. Each template carries one Messages API setting that Claude Fable 5.2 rejects.

| Setting | Why it fails |
| --- | --- |
| `thinking: {"type": "enabled"}` with `budget_tokens` | Adaptive thinking is always on |
| `thinking: {"type": "disabled"}` | Adaptive thinking is always on |
| `tool_choice: {"type": "any"}` | Forced tool use isn't supported |
| `tool_choice: {"type": "tool", "name": "..."}` | Forced tool use isn't supported |

The two `tool_choice` cases return `invalid_request_error`. To repair the first pair, omit `thinking` or send `{"type": "adaptive"}`, and control depth with the effort parameter. For the second pair, use `tool_choice: {"type": "auto"}`.